# Design note: how code reaches the ultrareview sandbox in Claude Code

Ultrareview, a research preview started with `/code-review ultra`, does its work in a cloud sandbox instead of on the developer's machine. Several of its requirements follow from where it runs and how the code gets there.

**Identity.** The review is a cloud session on Anthropic's infrastructure, which is why it requires a claude.ai sign-in. A developer who has been using an API key switches by unsetting `ANTHROPIC_API_KEY` (or whichever credential outranks a `/login` sign-in), restarting Claude Code, and running `/login` with the claude.ai account.

**Path one: branch review.** Claude Code bundles the state of the local repository and uploads it to the sandbox. This transfer is governed by the rules for uploading a local repository to a cloud session. They address size limits, checkout requirements, and the handling of uncommitted changes in files whose names look like credentials or keys, such as `.env` and `*.tfvars`.

**Path two: pull request review.** Here Claude Code uploads nothing from the machine. The sandbox clones the pull request from `github.com` using the GitHub account connected to the user's Claude account, and that account therefore needs read access to the repository. The `/web-setup` command connects a GitHub CLI login to the Claude account.

**The checkpoint before launch.** In an interactive terminal session, a confirmation dialog comes before the launch. It displays the review scope together with the remaining free runs or the estimated cost, and for a branch review the scope lists the file and line count. Confirming sends the review to the background and leaves the session free for use.